`context_management.edits` must include the `compact_20260112` edit on each Claude API message thread request that contains a `compaction` block, the summary written by threshold compaction (beta). The edit does more than ask for a new summary: a request that holds the block but lacks the edit is rejected with a 400 error. Threads accept it in one form only, with `pause_after_compaction` set to `true` and no `instructions` (`trigger` is allowed), on the Claude API, Claude Platform on AWS, and Claude in Microsoft Foundry.

```json
{
  "context_management": {
    "edits": [{ "type": "compact_20260112", "pause_after_compaction": true }]
  }
}
```